A site reliability engineer at an online retailer wants to find out what happens to the checkout service when something breaks. She would like to work through that question from Claude, so she looks in the Claude marketplace for a tool that covers deliberate failure testing.

The Steadybit plugin, at claude.com/marketplace/plugins/steadybit, fits her goal. Its listing describes it this way: "Explore your systems, assess service reliability, design and run chaos experiments, and explain experiment runs in Steadybit." A chaos experiment introduces a fault on purpose to see how a system responds. Those four activities match her plan: look at the system, judge how reliable the service is, build and run a test, and get an account of the run afterward. The listing page has an "Add to Claude" link, which opens in a new tab.